Context editing lets a Claude API developer selectively clear content from conversation history as it grows, through tool result clearing (`clear_tool_uses_20250919`) and thinking block clearing (`clear_thinking_20251015`). The feature is in beta on every model. Using it requires the beta header `context-management-2025-06-27`. Beta headers give access to experimental features and new model capabilities before those become part of the standard API.